**File transfer checks: no call, or a first call with no upload**

An upload in Claude's experimental file transfers starts with a first tool call, which your MCP server answers with an upload request naming a target URL on your storage. If the server receives no call, check its address against your Connectors Directory listing, and check the tool's schema against the file argument. If the first call arrives but storage receives no upload, check the URL's host against the file transfer requirements, any `include` target against its rules, and the server's response against the upload request format.